Classmethod, a Japanese cloud integrator, shipped more code to production after adopting Claude Code. Anthropic's customer story measures this in merged pull requests, which went from 108 in January to 165 in May-June. According to the same story, the increase in code contributions enabled the Classmethod team to deliver features and fixes faster.